**Q: Does bringing in a second model through the advisor tool rule out zero data retention?**

It doesn't. The advisor tool, a beta feature in which an executor model consults a higher-intelligence advisor model mid-generation, is eligible for zero data retention (ZDR). The caveat is that restrictions apply to Covered Models.

Covered Models, such as Claude Opus 5.6, require 30-day data retention unless your organization qualifies to use them with ZDR. The requirement also applies when the Covered Model serves as the advisor, and the request fails if your organization or workspace doesn't meet it. When you can't meet it for Claude Opus 5.6, use Claude Opus 5.5, which isn't a Covered Model and can advise the same executors.